**Got a 400 right after trimming some text from an earlier message in my tool runner conversation. The request looks valid. What happened?**

Check whether your Claude model has preserved thinking. On those models, editing an earlier message, the system prompt, or the tools invalidates the thinking blocks that come after the edited content. The next request from the SDK tool runner (beta) can then get a 400 error. This can happen even when your request never asked for thinking.

The fix is to avoid editing what the runner already sent. If you were trimming to shorten the history, compact the conversation, either at a token threshold or on demand. If you wanted different tool output, some SDKs let you edit a tool result before it's first sent.